**Can I use any model as the advisor?**

*I tried `claude-opus-4-8` as the request model with `claude-haiku-5-5` in the advisor tool and the Claude API returned a 400. Why?*

That pairing is invalid. The advisor tool (beta, `advisor_20260301`) requires the advisor, named by `model` in the tool definition, to be at least as capable as the executor, named by the top-level `model` on the request. An invalid pairing returns `400 invalid_request_error`. For a `claude-opus-4-8` executor, valid advisors include `claude-opus-4-8` itself, `claude-opus-5`, `claude-opus-5-5` and `claude-sonnet-5-5`, while `claude-haiku-5-5` is not accepted. The reverse arrangement works: a `claude-haiku-5-5` executor can take `claude-opus-4-8` as its advisor.